**`~/.claude/remote/` on a Claude Desktop SSH host**

`~/.claude/remote/` is a folder in the SSH user's home directory on the host of a Claude Desktop SSH remote session. It has these subfolders:

| Subfolder | Contents |
| - | - |
| `srv/<version>/` | The remote server |
| `ccd-cli/` | The Claude Code engine |
| `run/<id>/` | The server's socket, token, and log |
| `plugins/<id>/` | Plugins synced from the device |
| `session-folders/` | The remote server's record of the folders that sessions have worked in |